Config overrides for the mouse tools of the `computer` toolset are defined per tool in the Claude Messages API. For `left_mouse_down` the overrides object is `ComputerLeftMouseDownConfig`, and for `left_mouse_up` it is `ComputerLeftMouseUpConfig`. The `middle_click` tool uses `ComputerMiddleClickConfig`, `mouse_move` uses `ComputerMouseMoveConfig`, and `right_click` uses `ComputerRightClickConfig`. A tool's config type is separate from its input type and its tool use block type, as the three types for `right_click` show:

```
ComputerRightClickConfig
ComputerRightClickInput
ComputerRightClickToolUseBlock
```